# Headers and listeners in the Zoom Meeting SDK for Linux

The Linux reference of the Zoom plugin's Meeting SDK skill, a partner-built plugin kept in the anthropics/knowledge-work-plugins repository, treats the SDK's header files as the final word on the API. It cautions that specific methods and types may vary by SDK version and that reference samples may carry outdated method names. A developer should therefore confirm every method signature in the headers.

Authentication shows why this matters. The `IAuthService` interface takes its callback through `SetEvent(IAuthServiceEvent*)`, and the app authenticates with a JWT through `SDKAuth(AuthContext&)`. Both return `SDKError`, as does `LogOut()`. Four further methods report state: `GetAuthResult()` gives an `AuthResult`, `GetSDKIdentity()` a `const zchar_t*`, `GetAccountInfo()` an `IAccountInfo*`, and `GetLoginStatus()` a `LOGINSTATUS`.

The callback object handed to `SetEvent` is an event listener. The SDK's listener interfaces declare many pure virtual methods, and a class has to implement every one of them. Empty bodies are acceptable, as in these overrides from an `IAuthServiceEvent` listener:

```cpp
void onLogout() override {}
void onZoomIdentityExpired() override {}
void onZoomAuthIdentityExpired() override {}
```

An omitted method produces an "invalid new-expression of abstract class type" error, and the complete interface definition is found in the SDK header.

The headers have a weakness of their own: some do not include their dependencies, which leads to undefined type errors. The remedy is to place standard includes such as `<ctime>` and `<cstdint>` ahead of SDK headers and to order related SDK headers by dependency. For instance, `meeting_audio_interface.h` goes before `meeting_participants_ctrl_interface.h`.